Suppose the PDF to upload lives at `https://example.com/path/to/file` instead of on local disk. A Java application can open that address as a stream and give the stream to the Anthropic Java SDK, along with a filename such as `document.pdf` and the content type `application/pdf`. All three values are set on one builder, `MultipartField.<InputStream>builder()`. The expression below is the argument to `FileUploadParams.builder().file(...)`, and `client.files().upload(params)` then sends the built params to the Claude API.

```java
MultipartField.<InputStream>builder()
    .value(URI.create("https://example.com/path/to/file").toURL().openStream())
    .filename("document.pdf")
    .contentType("application/pdf")
    .build()
```